A developer's weekly cost export for a Claude for Government tenant began failing with a 400 error after one organization saved the relevant setting as off. He still needs figures for all the others.

His export uses a tenant usage key (beta), which reads usage and estimated cost across organizations through the Analytics API. Any request that covers an excluded organization, one kept out by its own **Config** settings, returns a 400 error. Two request changes read the remaining organizations. He can add this parameter:

```
allow_excluded_organizations=true
```

Or he can name the organizations to read in `organization_ids[]`.

The second option carries a risk. An organization missing from the list, such as one created next month, is left out of the response with no error, so he would have to keep the list current himself.